Being present in `content` doesn't mean a block was seen by the model that finished the answer. When a Claude API stream using the server-side fallback beta hits a refusal partway through and a fallback model takes over, the earlier non-text blocks remain in the response, unread by that model. Which blocks remain is decided differently if Resumable Messages is enabled on the request. What the fallback model picks up from is the first model's `text` blocks alone.